Halfway through linking his company's self-hosted GitHub to Claude Code, Stefan pauses on the pre-filled review screen. Several items only let the app look at things, and he wants a reason for each before he clicks **Create GitHub App**.

The manifest from Claude Code's guided setup for GitHub Enterprise Server (GHES), available for Team and Enterprise plans, grants read access to five permissions:

- **Actions**: reading CI status for auto-fix
- **Commit statuses**: reading CI status from providers that report commit statuses instead of check runs
- **Merge queues**: reading the commits in a merge queue and receiving `merge_group` events
- **Metadata**: required by GitHub for all apps
- **Organization members**: matching the Claude GitHub App on github.com, which uses it to check a connecting user's organization role when linking an installation

Contents, Pull requests, Issues, Checks and Repository hooks are read and write.